The tree under `.claude/hillclimb/<flow>/` is an exact contract. It holds the state and results of eval hill-climbing, where a Claude-powered app is changed and rescored round by round, and the report generator reads it directly. File names like `results.jsonl` and field names like `train_ids` must therefore match the layout precisely. The location is flexible: `.claude/hillclimb/<flow-name>/` is a reasonable default, and the working directory can sit wherever it fits the repository.